Automatic continue, Claude Code's default of waiting out a claude.ai usage limit and resuming the task (v2.1.234 or later), doesn't start by itself in three cases:

- Remote Control and agent team teammate sessions, where a person at that terminal can still start a wait
- A reset more than 24 hours away, as a weekly limit can be
- An Opus or Sonnet limit while you run a model outside that family, since your next turn may not hit it

`opusplan` and other model settings that run plan mode on the limited family don't get the third exception.